**Q: My project moved to Claude, but the old copy in standalone Claude Design is still shared with half the team. Can I change who has access?**

On Team and Enterprise plans, the project's owner can reduce access to that read-only copy. Use "Share" to remove people, lower their access, or turn off the copy's link. This option isn't available for design systems.

Granting access works differently. To add someone, share the artifact in Claude, which is where the moved project now lives and where work continues. The sharing controls on the standalone copy keep working until standalone Claude Design closes on December 14, 2026.